Marisol has a Kubernetes cluster ready and a Helm command copied into her notes, but the setup asks for an environment id and a key that she does not have yet. She wants her game studio's Claude agents to do their work on the studio's own machines.

What she is installing is the self-hosted sandboxes of Claude Managed Agents, one gVisor pod per session, through the `cma-sandboxes` Helm chart. One release of the chart holds the sandboxes of one environment, so the environment comes first. She creates it with the `ant` command line, giving it the self-hosted type:

```sh
ant beta:environments create --config 'type: self_hosted'
```

Next she needs an environment key for that environment, which the Console issues. The key and the environment's id later go, together with the base URL, into a Kubernetes Secret that the chart's dispatcher pod mounts.